**The tools of Brave (AppleScript), compared by purpose**

The Claude marketplace on claude.com lists Brave (AppleScript) as an extension for controlling the tabs, windows and navigation of Brave Browser. A tool is a named action that the extension makes available to Claude, and this extension has ten. They can be sorted into four groups by what they act on.

| Group | Count | Tools |
|---|---|---|
| Tabs | 5 | `get_current_tab`, `list_tabs`, `close_tab`, `switch_to_tab`, `reload_tab` |
| Navigation | 3 | `open_url`, `go_back`, `go_forward` |
| Running JavaScript | 1 | `execute_javascript` |
| Reading page content | 1 | `get_page_content` |

Tabs account for half of the set. Two of the five tab tools retrieve information, since `get_current_tab` concerns the current tab and `list_tabs` lists tabs. The other three change something by closing a tab, switching to one or reloading one.

Navigation is the next largest group. Its tools cover opening a URL with `open_url` and moving in either direction with `go_back` and `go_forward`.

The last two tools fall outside both groups. With `execute_javascript`, Claude has a way to run JavaScript in Brave Browser, and with `get_page_content` it has a way to read what a page contains.

Taken together, the ten tools serve the capabilities that the listing names for the extension: tab management, navigation, page content reading and browser automation.